**How did PwC keep 400 people moving at a steady pace through a one-hour Claude Code class?**

The firm built the pacing into Claude Code itself with a coach plugin. PwC partner Ussama Baggili told Anthropic that he wondered whether a skill or plugin within the training could help people pace forward as they typed their prompts. The resulting coach plugin has three jobs. It tells trainees what the training will take them through and helps set its structure. It walks them through the steps to their first prompt. It also coaches them on working with Claude by keeping the outcome in mind first and then working backwards from there.